**We use customer-managed encryption keys with the Claude API. What's the fallback if an `external_key.failed` webhook gets lost?**

List your keys and validate each one. Organization webhooks, a beta feature, send encryption key events when your key management service (KMS) keeps refusing one of your keys or when the key works again. Anthropic can drop such an event without notifying you, so run this check at a regular interval, such as daily, and after any outage of your endpoint.

For a key about which you received no event, a validation result of `success` needs no further checks unless Messages API requests are failing. Before you go through the keys, confirm that your webhook endpoint's `state` is still `enabled`.